The `{target}` segment of `DELETE /v1/organizations/plugins/{plugin_id}/installation_settings/{target}` accepts a group's `rbac_group_` ID in the Claude Enterprise Plugins API. The call then removes the installation setting that this group holds on an organization-owned plugin. Members of the group fall back to the plugin's organization-wide value, or to the setting of another group they belong to. A group with no setting of its own on the plugin produces `404`. The `write:plugins` scope is required.